Linking is required before a company can offer zero data retention (ZDR) through a cloud platform to customers (end customers) whom Anthropic approved. Claude Models on Google Cloud (Google managed) needs linked Google Cloud projects, and Amazon Bedrock needs linked AWS accounts. The company can't unlink either kind itself. For Microsoft Foundry, it asks its account team to link the Foundry organization.